**Q: How do I get a Zoom meeting to cloud-record automatically via the API?**

Set `auto_recording` to `"cloud"` inside `settings` when you create the meeting. The Zoom plugin's Meeting SDK Bot (Linux) guide does this with a `POST` to `https://api.zoom.us/v2/users/{userId}/meetings`, authenticated with an access token in an `Authorization: Bearer` header:

```bash
curl -X POST "https://api.zoom.us/v2/users/{userId}/meetings" \
  -H "Authorization: Bearer YOUR_ACCESS_TOKEN" \
  -H "Content-Type: application/json" \
  -d '{
    "topic": "Bot Recorded Meeting",
    "type": 2,
    "start_time": "2026-03-06T18:00:00Z",
    "settings": {
      "auto_recording": "cloud"
    }
  }'
```

Replace `{userId}` and `YOUR_ACCESS_TOKEN` with your own values. The guide uses this request when Zoom-managed cloud recording is wanted instead of raw media capture by the bot.